Genealogy fans paste entire family letters and diaries into a heritage website. To learn how big each submission is for Claude, the site's C# backend currently sends a full request for a reply, throws the reply away and looks only at the usage numbers.

A dedicated call exists for this measurement. In the Claude C# SDK, `client.Messages.CountTokens` accepts a `MessageCountTokensParams` holding the `Model` and the `Messages`, and it returns a `MessageTokensCount`. Its `InputTokens` property, a `long`, is the number of input tokens:

```csharp
MessageTokensCount result = await client.Messages.CountTokens(new MessageCountTokensParams {
    Model = "claude-opus-5-6",
    Messages = [new UserMessageParam { Content = diaryText }],
});
long tokens = result.InputTokens;
```

If the count should include tools, note that `MessageCountTokensParams.Tools` takes `MessageCountTokensTool` values rather than the `ToolUnion` values used when creating a message.